**Design note: preparing a gateway for the Claude API's P-384 certificates**

*Context.* Our services reach Claude through a gateway. The TLS certificates for three hosts, `api.anthropic.com`, `platform.claude.com`, and `claude.ai`, are moving to keys on the P-384 elliptic curve, also named `secp384r1`. Most clients will need no change, but support should be verified now.

*Decision 1: remove certificate pins.* Any pin on a leaf or intermediate certificate for these hosts is deleted.

*Decision 2: test along the real path.* The URL `https://code.claude.com/docs` uses P-384, so it serves as the probe. The request must use the client, proxy, and TLS settings that carry our Claude traffic. A handshake failure with an error like `wrong curve` tells us that a fix is required.

*Decision 3: prefer TLS 1.3.* Either enabling TLS 1.3 or enabling the `secp384r1` curve resolves the failure. We pick TLS 1.3 because it is the recommended fix and because the Claude API will make it mandatory in the future.

*Decision 4: change the outgoing side.* On a proxy or gateway, the fix belongs on the outgoing connections, meaning those that the gateway opens toward Claude.

*Decision 5: add without removing.* The TLS versions and curves that are enabled today stay enabled. Switching them off can break connections, so the change consists only of additions.